The evaluator-optimizer pattern is a workflow pattern for apps built with the Claude API, where a workflow means a series of calls to Claude through predetermined steps. It has two roles. The producer takes input and creates output. The grader evaluates that output against some criteria. What the producer submits becomes the final output once the grader accepts it.